A customer's review responses in an Enterprise Frontier Safeguards (EFS) bucket can be read by Anthropic but not written, altered or deleted by any role in the stack. Other content is handled differently: transcripts, review cases, summaries and notices are written and deleted, cases are read, and retained data is written, read, maintained, purged and verified. A customer who later changes what the S3 bucket holds does not have to update the CloudFormation stack, because every stack already contains all seven roles.